**Q: I run a small shop and I'm new to Claude plugins. Is there something from Anthropic that just tells me how my business is doing, without me opening every app one by one?**

Yes. Anthropic's small-business plugin, published in the GitHub repository anthropics/knowledge-work-plugins, includes a skill called business-pulse. It produces a one-page, cross-functional snapshot for owners of small and medium businesses. The skill instructs Claude to pull live data from every tool you have connected, synthesize that data into a single scannable brief, and surface the single most important thing to act on today. Its own summary of the idea is "One prompt, one page." The plugin does not provide financial, tax, legal or HR advice, so review the output before you use it.